A long-haul pilot is away for days at a time and doesn't want to be the only adult who can adjust his children's iPhones. His wife, his mother and the evening sitter all take turns with the kids. He manages the phones through the Tinyphone plugin for Claude, which keeps only chosen apps on a kid's or a parent's iPhone. Its `tinyphone-family-members` skill is the part that fits. The marketplace listing says it covers the people who manage a family's phones in Tinyphone, naming "a second parent, a grandparent or a sitter helping," along with their roles and inviting someone. He can raise the question of roles with Claude and ask it to invite his wife. According to the listing, Claude asks him before it invites anyone.